Keeping a single workspace, or the whole organization, under a budget smaller than the tier's monthly cap takes the Admin role in the Claude Console for Claude Platform on AWS. Go to `platform.claude.com/spending/spend-limits` and add an email recipient first, because a limit needs one. A recipient under **Organization limit** serves organization and workspace limits alike; a workspace limit can instead rely on one under **Workspace limits**. Then, in the matching section (selecting the workspace if needed), choose **Set limit** or **Adjust limit** beside **Monthly spend limit** and enter US dollars at list prices.